**After I picked an environment for my Claude Console session, a warning said it blocks MCP servers. Is that something known to happen with tunnels?**

Yes, that warning can appear. When you create a Claude Console session that uses an MCP tunnel, the Claude Platform research preview feature for reaching private MCP servers, you add the server under **MCP servers**, choose the tunnel, set **Subdomain** and **Path**, and then select an environment. At that point the Console may warn that the environment blocks MCP servers. The message concerns the environment that you selected. Anthropic's guidance titled "Use the tunnel in an agent" covers what to do when you see it.